`inferenceBedrockBaseUrl` is a string key in Claude Desktop on 3P, shown as "Bedrock base URL" and available since version 1.2581.0. It is meant for VPC endpoints or gateway proxies. The value starts with `https://`, continues with the host, and ends with whatever path that host needs. For Amazon's Bedrock Mantle hosts, the required path is `/anthropic`.